`getBatchStatelessPricingByAssetClass` is the TRES Finance GraphQL query for pricing multiple assets at once. Each request gives `assetClass` (the asset class ID as a string), `currencies` and `timestamp`.

```graphql
query GetBatchPricing($requests: [GetBatchPricesByAssetClassRequest]!) {
  getBatchStatelessPricingByAssetClass(requests: $requests) {
    prices
    assetClassId
    symbol
  }
}
```

The tres-cost-basis skill in the TRES Finance plugin for Claude Code tells Claude to send one request per `missing_fiat` issue, built from that issue's `assetClass.id` and `tx.timestamp`. Claude then shows the prices found and applies them by bulk fiat edit only if the user confirms.